**How do I stop runaway generation for certain while still letting Claude pace itself on a long agent task?**

Use two settings with separate jobs. `task_budget`, a Messages API beta on supported models, gives Claude a token target for the whole agentic loop, but it's only advisory. `max_tokens` is the enforced part, so choose a reasonable value as the absolute ceiling for each request. A response that hits it is truncated and returns `stop_reason: "max_tokens"`.

In the Python SDK with Claude Opus 5.6:

```python
client = anthropic.Anthropic()

with client.beta.messages.stream(
    model="claude-opus-5-6",
    max_tokens=32000,  # hard cap for this request
    output_config={
        "effort": "high",
        "task_budget": {"type": "tokens", "total": 100000},  # pacing target
    },
    messages=[{"role": "user", "content": "Find the cause of the failing tests."}],
    betas=["task-budgets-2026-03-13"],
) as stream:
    response = stream.get_final_message()
```